# Design note: tooling built on Claude Code sessions

**Goal.** The team wants three things: a short summary of a finished session on demand, a kept copy of each transcript, and a TypeScript dashboard that shows Claude's messages.

**Rejected: parsing `/export` output.** The Claude Code `/export` command produces a rendered transcript for a person to read. Scripts have structured interfaces instead (`claude -p` with JSON output, `claude -p --resume`, the `transcript_path` field, and the Agent SDK), and the choice among them depends on what triggers the script.

**Summary on demand.** The script sends a follow-up prompt to an existing session by its ID and reads the structured response:

```bash
claude -p --resume <session-id> --output-format json "summarize what we changed" | jq -r '.result'
```

**Rejected: archiving in the session picker to keep transcripts.** That action only hides a session from the picker's list. Claude Code still deletes the archived session's transcript under the retention sweep rules. It has a side effect too: with feature-flag fetching on, `claude --continue` skips the session until someone brings it back or sends it a message.

**Keeping transcripts.** Hooks and status line commands receive a `transcript_path` field as input, holding the path to the session's transcript file. A `SessionEnd` hook can use it to archive the transcript when a session ends. The file's entry format is internal to Claude Code and changes between versions, so the hook stores the file and does not parse its entries.

**Dashboard.** The Agent SDK embeds Claude in a TypeScript or Python app and delivers each message programmatically, which matches what the dashboard needs.